**Q: With `fallbacks` turned on, can I delete my refusal-handling branch?**

Keep it. Server-side fallback (beta on the Claude API and on Claude Models on Google Cloud, Anthropic managed) retries refused requests on another model, but not always. The refusal is returned, with no later entry run, when:

- its category is excluded,
- default routing has no model for that category,
- a tool-use block is open in a stream,
- a compaction summary was declined.

A fallback model that is rate limited, overloaded, or blocked by a workspace rate limit of 0 has the same effect. On a message thread, the API might skip a fallback model. Requests that use structured outputs or strict tool use have further no-fallback cases, and every model can also decline, leaving `stop_reason` as `refusal`.